**Sprites plugin: there are checkpoint tools, including a restore, right?**

Right. The Sprites MCP server, which lets Claude manage Sprites (persistent, hardware-isolated Linux computers, per the Claude marketplace listing), has four checkpoint tools, and restore is one of them:

- `checkpoint_create`
- `checkpoint_get`
- `checkpoint_list`
- `checkpoint_restore`

Going by their names, they create a checkpoint, get one, list checkpoints and restore a checkpoint. All four share the `checkpoint_` prefix, and together they account for four of the eighteen tools on the Sprites plugin's page.